**Skill scanning in Claude Desktop on 3P: text changes after a Pass or Caution**

Skill scanning in Claude Desktop on third-party (3P) has a model check the skills and plugins that users add. When a skill or plugin gets the result **Pass** or **Caution**, the app changes some characters in its text files. For example, Windows line endings become Unix line endings, curly quotes and no-break spaces are replaced, and most invisible and control characters are removed. Neither the user nor the administrator is told about these changes, and the app keeps no copy of the original files.